# Return values versus callbacks in Zoom Windows Meeting SDK authentication

The Windows authentication example in the Zoom plugin for Claude, published in Anthropic's knowledge-work-plugins repository, receives two kinds of answers from the SDK.

**Immediate answers: `SDKError` return values.** Each setup call returns a code that the example compares with `SDKERR_SUCCESS`.

- `InitSDK(initParam)` is called with an `InitParam` whose `strWebDomain` and `strSupportUrl` are both `L"https://zoom.us"`, whose `emLanguageID` is `LANGUAGE_English`, and whose `enableLogByDefault` and `enableGenerateDump` are `true`.
- `CreateAuthService(&g_authService)` supplies an `IAuthService` pointer.
- `SetEvent` registers the listener object on that service.
- `SDKAuth(authContext)` submits the JWT (JSON Web Token). Beforehand the example rejects an empty token, which it holds in a `std::wstring`, and places it in an `AuthContext` with `authContext.jwt_token = jwt_token.c_str()`.

**Later answers: callbacks.** A successful return from `SDKAuth` confirms only that the call was made. Whether authentication succeeded is reported afterwards through `onAuthenticationReturn`, which the app must wait for.

**How each kind moves the state.** The plugin's guide models the SDK as a state machine. Direct calls cause the early transitions: `InitSDK()` takes UNINITIALIZED to INITIALIZED, and `CreateAuthService()` plus `SDKAuth()` lead to AUTHENTICATING. Reaching MEETING READY requires the callback to deliver `AUTHRET_SUCCESS`. The pattern repeats for meetings: `Join()` or `Start()` leads through JOINING, and IN MEETING, where controllers are usable, begins when `onMeetingStatusChanged` reports `MEETING_STATUS_INMEETING`.